A middleware, as REVIEW.md in anthropics/anthropic-sdk-ruby defines it for the Anthropic SDK for Ruby, is an object with `#call(req, nxt)`. The file's repository-specific rules tell reviewers to report as Important a middleware built from separate request and response hooks. The same report applies to a middleware API for users that is built from such separate hooks.